**A starting model for Claude Code sessions that `/model` can still override**

Suppose new Claude Code sessions should begin on a particular model, but a person's own selection in `/model` should win and should still be in effect after a restart. `ANTHROPIC_MODEL` does not behave that way. The environment variable that does is `ANTHROPIC_DEFAULT_MODEL`, which arrived in Claude Code version 2.1.236 on August 19, 2026.